Re-write costs less than $0.01 USD apart from an untouched session, and cache reads holding at 91% of prompt tokens, are what Anthropic saw on August 24, 2026 despite an effort switch and an added tool. The model was Claude Sonnet 5, running a triage agent with the 5-minute cache. Sending the same pair of edits with the request that set off the conversation summary gave only 86% cache reads. The good result came from waiting for the first request after compaction.